# How to run Claude Code Action v1.0 on AWS Bedrock or Google Vertex AI

Version 1.0 of Claude Code Action (`anthropics/claude-code-action`) is the version that its migration guide recommends for all new workflows. A v0.x workflow still runs, with deprecation warnings, but future versions may remove the deprecated inputs entirely. These steps set up a cloud provider with v1.0 inputs.

**Step 1: Turn on the provider.** Set `use_bedrock: "true"` for AWS Bedrock or `use_vertex: "true"` for Google Vertex AI.

**Step 2: Name the model in `claude_args`.** This input is a multi-line YAML string of Claude Code CLI arguments, and `--model` is the flag that specifies the Claude model. The guide's examples write the model ID differently for each provider.

```yaml
- uses: anthropics/claude-code-action@v1
  with:
    use_bedrock: "true"
    claude_args: |
      --model anthropic.claude-4-0-sonnet-20250805-v1:0
```

```yaml
- uses: anthropics/claude-code-action@v1
  with:
    use_vertex: "true"
    claude_args: |
      --model claude-4-0-sonnet@20250805
```

**Step 3: Add other flags as needed.** The same `claude_args` string holds `--max-turns 10` to limit conversation turns, `--allowedTools Edit,Read,Write` to enable those tools, `--disallowedTools WebSearch` to disable that tool, and `--mcp-config` to add MCP server configuration.

**Step 4: Carry over environment variables.** If the old workflow used `claude_env` with lines like `NODE_ENV: test`, those values do not go in `claude_args`. They move to the `settings` input as JSON with an `env` object:

```yaml
settings: |
  {
    "env": {
      "NODE_ENV": "test",
      "CI": "true"
    }
  }
```